An agent loop that drives computer use on Claude Opus 5, 4.8, 4.7, 4.6, 4.5, 4.1, or Claude Sonnet 5 needs updating for Claude Opus 5.6, and computer use itself moves to the toolset. For applications leaving Claude Opus 5.5 or Claude Sonnet 5.5, the computer use step is specific to Amazon Bedrock. There, the toolset takes the place of the `computer_20251124` tool.